Once Zoom cloud recordings have been downloaded, two tasks remain: keeping the files in your own system and tracking their status. S3 and GCS are the storage services given as examples, and the "etc" that follows them leaves the choice open to others. Together these tasks make up the final step of "Recording Pipeline (Webhook -> Download -> Store)", the four-step example in the rest-api skill of the Zoom plugin for Claude, located under `partner-built/zoom-plugin` in the anthropics/knowledge-work-plugins repository.